**32 endpoints, counted whether on or off**

Thirty-two is the most organization webhook endpoints that one organization can have on the Claude API, where the feature is in beta. An organization with 30 active endpoints and 2 disabled ones has reached that total. Whether a given endpoint is on or off shows in `state`, whose values are `enabled` and `disabled`. For an endpoint that Anthropic disabled, the explanation sits in a field that is empty in every other case, `disabled_reason`.